`Query.streamInput()` and prompt streams changed in version 0.3.346 of the Claude Agent SDK for TypeScript: both began refusing control messages. The refusal is a `TypeError`, and that error ends the `query()`. One kind of item is handled differently. An `update_environment_variables` item does not raise the error; the SDK skips it and issues a process warning.